# Decision guide: what to put in an MCP sampling request under version 2026-07-28

**Is sampling still part of the protocol?** Yes, with a warning. `sampling/createMessage`, the Model Context Protocol (MCP) request by which a server has the client sample an LLM, is deprecated as of protocol version 2026-07-28 under SEP-2577. The deprecation covers `CreateMessageRequest` and `CreateMessageRequestParams`, and both stay in the specification for a minimum of twelve months.

**What does a plain text question need?** A basic request carries one user message, model preferences, a system prompt and a token limit:

```json
{
  "method": "sampling/createMessage",
  "params": {
    "messages": [
      { "role": "user",
        "content": { "type": "text", "text": "What is the capital of France?" } }
    ],
    "modelPreferences": {
      "hints": [{ "name": "claude-3-sonnet" }],
      "intelligencePriority": 0.8,
      "speedPriority": 0.5
    },
    "systemPrompt": "You are a helpful assistant.",
    "maxTokens": 100
  }
}
```

Only `messages` and `maxTokens` are mandatory in these params.

**Should the server set `includeContext`?** This field asks the client to attach context from MCP servers to the prompt. Servers SHOULD leave it out or set it to `"none"`. The other two values, `"thisServer"` and `"allServers"`, were deprecated earlier than sampling, as of protocol version 2025-11-25 (SEP-2596), and their removal will come no later than that of the Sampling feature (SEP-2577). A server SHOULD send one of them only to a client that declares `ClientCapabilities.sampling.context`.

**Should the server send `metadata`?** Use this optional JSON object when there is something to pass through to the LLM provider. The format is specific to each provider, so its contents have to suit the provider that receives them.